**No `create` or `update` on `rbac_groups`?**

*I've used the Anthropic Python SDK for a while, and writes are usually `create` or `update`. For Claude Code managed settings on one RBAC group, I see neither. How do I write them?*

For this beta resource the write method is called `set`. It takes the ID of the RBAC (role-based access control) group, followed by keyword parameters:

```python
groups = client.beta.organization.claude_code.managed_settings.rbac_groups
written = groups.set(rbac_group_id, **params)
read_back = groups.retrieve(rbac_group_id)
```

Under the hood, `set` is POST /v1/organizations/claude_code/managed_settings/rbac_groups/{rbac_group_id}. To read a group's settings, call `retrieve`, which sends GET to the same path and needs only the group ID. The two calls share a return type, `BetaClaudeCodeRBACGroupManagedSettings`.